**Briefing: durable and transient data in the Chat SDK × Managed Agents quickstart**

`managed-agents/chat-sdk` in anthropics/claude-quickstarts pairs Vercel's Chat SDK web adapter with one Claude Managed Agents session per conversation. Its data falls into three groups.

**Durable, held by Managed Agents**

- *The chat list.* The sidebar is `sessions.list({ agent_id })`, a server-side filter that excludes archived sessions by default.
- *The transcript.* `sessions.events.list()` returns the event log, and `src/sessions.ts` rebuilds bubbles from `user.message` and `agent.message` events.
- *Research context.* The session holds it server-side, so the analyst remembers earlier research when a user follows up in a replayed chat.
- *The title.* A fresh conversation's first message is sent as `useChat` message metadata and written with `sessions.update()`, which keeps the sidebar and the Console in agreement.

**Held on the app server**

Only Chat SDK internals live here. `createMemoryState()` in `src/bot.ts` tracks message dedup and locks, and `persistMessageHistory: false` keeps message bodies out of it. The browser has the live transcript.

**Transient**

- *Streaming previews.* The text fragments shown while a message is being written are best-effort and never persisted. They always form a verbatim prefix of the buffered `agent.message`, which is authoritative, so the server sends `final.slice(sent.length)` and ends. When a model request errors and no buffered event follows, `span.model_request_end` closes the preview.
- *The activity feed.* Web adapter v1 carries message text only, with no tool or data parts, so progress uses a second lane. Events such as `agent.tool_use` (with a short input hint), `agent.tool_result`, `agent.thinking`, `span.model_request_start` and retries pass through the `TurnHooks.activity` callback, and `src/app.ts` fans them out per thread on `GET /api/activity?conversation=...`. The feed stores nothing, so a tab that attaches mid-turn sees only the remainder of that turn.